**`anthropic-beta` values and new Claude Code releases**

`anthropic-beta` is a header for which new Claude Code releases add values, and releases add request body fields as well. An LLM gateway that hasn't kept up with these additions shows `400` responses in its log after developers update Claude Code. Two practices prevent this. Forward `anthropic-*` headers and request bodies verbatim, and test each new Claude Code release against the gateway before it reaches developers.